Exporting the right token doesn't guarantee that it gets sent. Imagine a CI job that connects a Google Cloud Storage bucket for Enterprise Frontier Safeguards (beta on Claude Platform): it places an `org:admin` access token in `ANTHROPIC_AUTH_TOKEN`, but the job's environment also holds an API key for other Claude API work. The `ant` CLI or Anthropic SDK picks the key and leaves the required token unused. The variable to remove from that environment is `ANTHROPIC_API_KEY`.